**`ReviewCreatesSummariesAndNotices`**

`ReviewCreatesSummariesAndNotices` is the statement that lets the review role put objects under `review-summaries/*` and `review-notices/*` in the Enterprise Frontier Safeguards (EFS) Terraform file for a customer-held Amazon S3 bucket on Claude Platform. These writes can only create new objects, because each must carry an `If-None-Match` header. They also need `aws:kms` encryption and the ARN of the bucket's key.

```hcl
{
  Sid      = "ReviewCreatesSummariesAndNotices"
  Effect   = "Allow"
  Action   = "s3:PutObject"
  Resource = ["${local.bucket_arn}/review-summaries/*", "${local.bucket_arn}/review-notices/*"]
  Condition = {
    StringEquals = {
      "s3:x-amz-server-side-encryption"                = "aws:kms"
      "s3:x-amz-server-side-encryption-aws-kms-key-id" = aws_kms_key.retention.arn
    }
    Null            = { "s3:if-none-match" = "false" }
    StringNotEquals = { "aws:SourceIdentity" = "anthropic-efs-review-removal" }
  }
},
```